To pass credentials from a Claude Code plugin to a Model Context Protocol (MCP) server reached over HTTP, put them in the server's `headers` object. A bearer token travels as `"Authorization": "Bearer ${API_TOKEN}"`. A key travels as `"X-API-Key": "${API_KEY}"`. A custom scheme can pair two headers:

```json
{
  "headers": {
    "X-Auth-Token": "${AUTH_TOKEN}",
    "X-User-ID": "${USER_ID}"
  }
}
```

These three patterns, labelled token-based, API key and custom auth, come from the server types reference that ships with the mcp-integration skill of plugin-dev in anthropics/claude-plugins-official.